**Tool permissions and Cowork approval modes**

Tool permissions let you choose what Claude can use in each of your connectors. They matter in Claude Cowork because two approval modes, **Automatically approve** and **Skip all approvals**, apply to connectors as well as to Claude's other actions. One interaction needs care: under **Skip all approvals**, a tool set to **Needs approval** runs without asking you. That mode never pauses, even for unsafe actions, and can put your data at risk.